Each time an editor toggles "British spelling" in a newsroom's copy-editing tool, the code rebuilds the top-level `system` field of its Messages API request to `claude-sonnet-5-6`. The long article discussion is then no longer read from the prompt cache.

Position explains it. The `system` field sits ahead of every message in the conversation. For instructions known at the outset, such as the house style guide, that is ideal for prompt caching: they belong to the stable prefix, and later turns hit the cache. Editing the field, however, alters the very beginning of the prompt and invalidates the cache for everything that follows.

The style guide should stay in `system`, untouched. The spelling toggle belongs in a mid-conversation system message, a `{"role": "system"}` entry appended to `messages` where the rule becomes relevant. `claude-sonnet-5-6` supports these messages; unsupported models still need the top-level field.